**Why `name` is deprecated on RBAC roles in Java**

Java code that reads `name` on a role-based access control (RBAC) role is using a field that was deprecated on 2026-10-07, when `display_name` was added to those roles. The same release delivered typed computer and browser toolset tool calls, `url_sources` in the config of the Managed Agents `web_fetch` tool, and `include_default` for listing workspaces. All of it came in Anthropic Java SDK 2.69.0.